AI Fluency for Scientists (beta), a Claude Academy course, is aimed at working scientists in the life sciences. The audience spans three kinds of practice: bench science, computational work and clinical work. Prior experience with AI is not a prerequisite, so a researcher who has never used an AI tool can enroll.